Priya runs the backend for a small delivery app, and after each incident she notices the same waste. She digs up an answer in the logs, fixes the bug, and everything she learned stays in a chat window. She wants to ask questions about production in ordinary sentences and keep the useful results.

The Bronto connector, listed in the Claude marketplace, is built around that loop. It lets a user query observability data, meaning the telemetry a system produces while running, in plain language. What the user finds can then be turned into monitors, saved searches and Investigation Reports. Priya can add the connector to Claude from its marketplace listing, ask what went wrong last night, and then ask Claude to save the search or build a monitor from it.